A caterer has rough notes from a client call, an empty posting calendar and a list of regulars she hasn't heard from in months. Memorizing commands doesn't appeal to her.

She doesn't have to. The Claude for Small Business plugin accepts jobs described in plain English as well as commands, and that includes work aimed at growing the business. For the call notes she can ask Claude to "turn this into a proposal." For the calendar she can say "plan next week's content." For the lapsed regulars the request is "win back customers who stopped buying."

Every workflow in the plugin starts in approval mode, so Claude drafts and stages the work, and nothing sends or posts until she says so.